An executive assistant handles many small chores in his company's business applications. He has heard that his organization has ready-made Glean skills for such work, but he does not know which ones exist or how to set one going from Claude.

In the Glean plugin for Claude, the skill for this is glean_run. Its description on the claude.com marketplace listing reads: "Discover and run Glean skills for enterprise app tasks". That covers both halves of his problem, finding out what is available and then running it. glean_run is one of the plugin's six skills. The other five are catch-up, code-owners, codebase-context, find-examples and find-expert, each aimed at a particular kind of question, while glean_run is the one that discovers and runs Glean skills.